**My Agent Skill now loads on the right prompts and stays quiet on the wrong ones. Anything left to test, or does reliable triggering mean the skill is good?**

Reliable triggering shows that the `description` field in `SKILL.md` is doing its job, which is getting the agent to load the skill at the right time. A trigger test only records whether the skill was invoked, so it doesn't tell you how good the resulting work is.

Output quality is the next thing to evaluate. Set up test cases for the skill, grade the results it produces, and iterate based on what you find. The Agent Skills guide titled "Evaluating skill output quality" explains how to do each of those steps.